`CLAUDE_CODE_EXPERIMENTAL_CODE_MODE` is the environment variable that turns on Code Mode, an experimental Claude Code feature in which Claude combines related tool calls into one piece of JavaScript. It is set to `1` in the same command that launches Claude Code:

```
CLAUDE_CODE_EXPERIMENTAL_CODE_MODE=1 claude
```

Anthropic gave this command in its claude.com changelog on November 23, 2026, along with the instruction to update to version 2.1.331 or later and check the requirements first.